**Q: I thought moving from Internal use to Customer use was always self-serve and only the reverse needed a ticket. Wrong?**

Partly. You're right that going from **Customer use** back to **Internal use** in Anthropic's Verification Portal isn't something you can do yourself. But Anthropic support also handles some switches in the forward direction, from Internal use (only your team uses Claude) to Customer use (people outside your business use your product or service).

Examples include organizations whose company accepted the terms for Enterprise Frontier Safeguards (in beta on Claude Platform), organizations with Cyber Verification Program access, and organizations with any form of zero data retention. Plan the timing, because the switch ends access that's only for internal use and can block some requests.